The create request is the first turn of a message thread, a beta Messages API feature in which the server holds a conversation for a short time. It looks like an unthreaded call, with `system` and the complete `messages`, plus the `thread` field and the beta. The API stores the conversation, including Claude's reply, under the response `id`. In this Python example, `SYSTEM` is the system prompt, `history` is your own copy of earlier turns (empty at first), and `new_messages` is the current turn.

```python
reply = client.beta.messages.create(
    model="claude-opus-5-6", max_tokens=16000, cache_control={"type": "ephemeral"},
    system=SYSTEM,
    messages=history + new_messages,
    thread={"type": "create"},
    betas=["message-threads-2026-08-12"],
)
```